**Writing and running code inside Claude Desktop (Claude for Government)**

Members of a Claude for Government agency can write and run code with Claude Code without leaving the Claude Desktop app, and by default they are allowed to. An administrator who takes this away also stops them from continuing the Code sessions they already have. The **Config** page setting that governs this is **Code in Claude Desktop**, which is listed separately from the **Claude Code** setting for the command-line tool.